**Disclosing services that trust the deployment's network**

An admin API, or another service on the ports of the issuer URL, token endpoint or MCP server, may trust traffic from the network of a self-hosted Claude Managed Agents deployment. The operator needs to hear whether that is so. The person who reports it is the authorization server's administrator, who also passes along scope names, any client ID, the token endpoint and the exact issuer URL when setting up workload authorization grants, the JWTs traded for access tokens.